A data-cleaning service sets `X-Api-Key` by hand on its Anthropic clients, one in TypeScript and one in Go, so that a proxy can read it. The header shows up on normal calls but is missing from requests made by the SDK's environment work poller and worker.

That is expected in the SDK releases for API version `2026-10-21`. The poller and worker are given their own key, so they skip these client-level settings. In TypeScript v1, they leave `X-Api-Key` and `Authorization` default headers out of their own requests, including ones set like this:

```typescript
const client = new Anthropic({
  apiKey,
  defaultHeaders: { "X-Api-Key": apiKey, Authorization: null }
});
```

In Go, `environments.WorkPoller` and `environments.EnvironmentWorker` omit a hand-set `X-Api-Key`, such as one from `option.WithHeader("X-Api-Key", apiKey)`. The team should not count on the hand-set header to identify poller or worker traffic at the proxy.